Hoping to hide the monthly bill from a freelancer, the founder of a sourdough-coaching app strips most Claude permissions from the freelancer's IAM policy. The freelancer signs in to the Claude Console and still sees the cost breakdown.

On Claude Platform on AWS, IAM actions govern a Console page only when it reads and writes data through the AWS gateway. A page, or part of a page, that doesn't go through the gateway sends its requests directly to Anthropic and bypasses IAM action checks. **Usage**, **Cost**, **Logs**, and **Spend limits** work this way, and so does the **HIPAA compliance** card.

Editing IAM actions therefore won't close the **Cost** page. The Developer role includes read access to usage, cost, and rate limit information, while **Logs** and the **HIPAA compliance** card need the Admin role. Signing in at all requires `aws-external-anthropic:AssumeConsole`.